**Sharpening a tool's trigger condition without resetting the conversation**

A running Claude API conversation would benefit from a `search_database` description that states more clearly when to call the tool. The original `tools[]` array can be left alone. A system message appended to `messages[]` delivers the revised definition, which supersedes the earlier one of that name from that point forward. Computer use and browser use are excluded during the beta and must be declared in `tools`, then added by reference. For other tools, the block is a `tool_addition` with `tool` set to `{"type": "tool_definition", "definition": {...}}`, under beta header `inline-tools-2026-09-15`.